As an array of example input objects, `input_examples` lives inside a single tool definition in the Claude API's `tools` parameter. Omitting a parameter from one entry demonstrates that it is optional. In this Python definition, only `location` is required, and the New York entry has no `unit`.

```python
tools = [
    {
        "name": "get_weather",
        "description": "Get the current weather in a given location",
        "input_schema": {
            "type": "object",
            "properties": {
                "location": {
                    "type": "string",
                    "description": "The city and state, e.g. San Francisco, CA",
                },
                "unit": {
                    "type": "string",
                    "enum": ["celsius", "fahrenheit"],
                    "description": "The unit of temperature",
                },
            },
            "required": ["location"],
        },
        "input_examples": [
            {"location": "San Francisco, CA", "unit": "fahrenheit"},
            {"location": "Tokyo, Japan", "unit": "celsius"},
            {"location": "New York, NY"},
        ],
    }
]
```